**Three things that look like success: a comparison**

Anthropic's On-Call Kit ships `skills/triage/references/deploy-rollout.md` as a deep worked example of a triage reference after a quarter of incidents. Its incident numbers come from a fictional webshop-CI universe, and teams are expected to swap in their own material as `lessons.md` entries graduate into the file by PR; a new team's version begins thinner. Three rows of its correlation table describe results that seem to settle a question and do not.

| Apparent success | Condition | Usual meaning | Response | Example count |
|---|---|---|---|---|
| A hand-applied config fix worked, then vanished within hours | Deployment automation manages that config from a template | Automation re-applied its template over the manual change | Put the fix in the template | 2× (INC-137, INC-151) |
| Retrying the deploy "fixed it" | Nothing else changed | A race or dependency blip that will be back | Log it as unresolved in `lessons.md`, noting the retry | 3× (INC-135, INC-140, INC-153) |
| "End-to-end" tests passed and the deploy "succeeded", yet the downstream notification never fired | Every prior test injected downstream of the sender | The sender has never been tested | Test from the true entry point before trusting any component | 1× (INC-142) |

The three differ in what was actually gained. A manual edit is a real mitigation, but it buys time only until the next template apply. A working retry is, in the reference's words, "evidence, not resolution." The passing tests establish nothing about the sender, so the pipeline counts as unverified from its front door; in the INC-142 example this gap cost three false "verified" claims.